**Guessing the model string for a honeypot summarizer**

Ines runs decoy servers that attract attackers, and she wants Claude Mythos 5 to turn each night's captured sessions into a readable brief. Her config file has three commented-out guesses at the model's name, some with dots and some with dates appended.

None of the guessing is needed. On the Claude API, the model ID for Claude Mythos 5 is exactly:

```
claude-mythos-5
```

Having the right string is only half of the setup. Claude Mythos 5 is available solely to organizations that Anthropic has verified through one of its verification programs, such as the Cyber Verification Program. If Ines's company has been verified, she sets `claude-mythos-5` as the model and deletes the guesses. If it hasn't, the ID won't give her access, and the next step is applying to the program that covers her use case.